`ant auth login --profile admin --admin` signs you in interactively for Claude Admin API work with the `org:admin` scope. It needs the latest version of the `ant` CLI and belongs in this sequence:

```bash
ant profile list
unset ANTHROPIC_API_KEY
ant auth login --profile admin --admin
export ANTHROPIC_AUTH_TOKEN=$(ant auth print-credentials \
  --profile admin --access-token)
```

The first command lists profiles and marks the active one with an asterisk. The `unset` matters because the SDK and the CLI use `ANTHROPIC_API_KEY` in place of the token whenever that variable is set. Make your Workload Identity Federation requests from this same shell.